Links that do nothing when clicked in an MCP app widget come from a missing sandbox permission: the iframe has no `allow-popups`, so neither `window.open()` nor `<a target="_blank">` has any effect. The `build-mcp-app` skill in Anthropic's `mcp-server-dev` plugin routes outbound navigation through the host instead. An anchor's click is intercepted and cancelled with `preventDefault()`, and the URL is then handed to `app.openLink`, which can also be called directly:

```js
await app.openLink({ url: "https://example.com/cart" });
```